Search and Reverse Email Lookup are two FullEnrich services that use professional profile data obtained from data providers. For these services, FullEnrich states in its Claude marketplace listing that it acts as an independent controller and relies on legitimate interests under GDPR, as described in its Privacy Policy at https://fullenrich.com/privacy-policy. The listing adds that customers remain responsible for their own lawful use of the results.